# Four wrong assumptions about cloud providers in self-hosted Claude Managed Agents

Operators who move a self-hosted Claude Managed Agents server from the Claude API to a cloud provider can be tripped up by these beliefs.

**"AWS keys go in the settings file."** The Amazon Bedrock block needs no keys:

```yaml
inference:
  provider: bedrock
  region: us-east-1
```

Requests are signed with the credential that the AWS SDK's default credential chain locates on the host. That may be a task role or a pod identity, or `AWS_PROFILE` or `AWS_ACCESS_KEY_ID` on a workstation.

**"Bedrock receives the model ID exactly as the agent wrote it."** Unless told otherwise, the server adds `us.anthropic.` to the front of every ID. The result names a cross-region inference profile.

**"Changing profile family means overriding every model."** One setting, `inference.model_id_prefix`, switches the family, for example to `global.anthropic.`. Reserve `inference.model_id_overrides` for individual IDs, as in `claude-opus-5-6: us.anthropic.claude-opus-5-6`.

**"The Kubernetes Secret for a Foundry key always has the same name."** A Microsoft Foundry API key is supplied as `ANTHROPIC_FOUNDRY_API_KEY`. On Kubernetes it normally lives in the `cma-server-upstream` Secret, but a server values file with `earlierNames: true` uses another name for that Secret. In the Docker Compose stack, you pass the variable to the server instead.